Badri Narasimhan, Chief Technology & Business Growth Officer for William Grant & Sons, commented on the distiller's work with IFS Nexus Black, maker of the Claude-based assistant Resolve. Narasimhan said IFS Nexus Black "understood our industry—they weren't trying to apply something generic," and described the work as innovation that is "practical, fast, and connected to results, not theory."